**Reviewing a teammate's AKS-to-Claude setup script. What should `--issuer`, `--subject` and `--audience` be in `az identity federated-credential create`?**

That command creates a federated credential on the managed identity, which trusts your Azure Kubernetes Service (AKS) cluster's OpenID Connect (OIDC) issuer for one specific service account. It is a required step of Entra Workload Identity when federating to the Claude API.

```bash
az identity federated-credential create \
  --resource-group <RESOURCE_GROUP> \
  --identity-name claude-inference-identity \
  --name claude-inference-aks \
  --issuer "$AKS_OIDC_ISSUER" \
  --subject system:serviceaccount:inference:claude-inference \
  --audience api://AzureADTokenExchange
```

- `--issuer` takes the cluster's OIDC issuer URL.
- `--subject` follows `system:serviceaccount:<namespace>:<service-account>`.
- `--audience` stays `api://AzureADTokenExchange`, Microsoft Entra's fixed audience for incoming Kubernetes service account tokens.

Flag the script if it puts the Claude API audience app registration in `--audience`, because the two values are unrelated.